"Where did the catalog go?" asks the developer of an auto-parts lookup tool. A huge parts catalog sits in the system message, marked for reuse, yet the logged input count looks about as large as the mechanic's one-line question, even on the first call.

That count is expected with prompt caching in the Claude Messages API. When `cache_control` marks the end of the system message, `input_tokens` covers only the user message on every request. The catalog's tokens are reported in two other `usage` fields.

On the first request, `cache_creation_input_tokens` holds the token count of the entire system message, and `cache_read_input_tokens` is 0 because nothing was cached yet. On later requests within the cache lifetime (5 minutes by default), the two swap: `cache_read_input_tokens` holds the whole cached system message and `cache_creation_input_tokens` is 0. Logging all three fields shows where the catalog was counted.